**Scan effort levels: `low`, `medium`, `high`**

Scan effort is the Claude Security plugin setting that determines how deep a vulnerability scan in Claude Code goes. It has three levels:

| Level | Behavior |
|---|---|
| `low` | A quick first look; on a codebase scan it skips the architecture map |
| `medium` | The default |
| `high` | Everything `medium` does, with more vulnerability hunting in the same code |

The level doesn't alter how findings are checked: all three apply the same independent verification.